**Do subagents need mid-conversation system support too?**

Consider a Claude Managed Agents (beta) agent whose subagents run on different models than its own. When you add system-level context mid-session, those subagent models are never examined for mid-conversation system support. Only the agent's primary model is checked. The reason is that the added context goes to the primary thread alone, which is how the `system.message` event is delivered.